**Dividing due diligence into workstreams**

Seven areas of review make up the checklist. Five are listed without a condition: financial, commercial, legal, operational and HR / people diligence. A sixth, IT / technology, is meant for tech-enabled businesses, and a seventh, environmental / ESG (environmental, social and governance), is added where applicable. This is the structure used by dd-checklist, the due diligence skill in the private-equity vertical plugin that Anthropic publishes on GitHub in anthropics/financial-services.